Kwame keeps a calendar reminder that says "check whether the new workbook is in, then start the slides." He handles board prep for a freight company, where the pack is due the same week every quarter, and he has already customized a Claude Cowork skill that builds the headline, drivers and outlook pages.

A scheduled task in Claude Cowork replaces the reminder. He types `/schedule` in the prompt, or opens Scheduled in the Cowork sidebar:

```
/schedule Every Monday at 9am, if a new variance workbook is in FY26-Close/Board-prep, build the three exec slides from it and write the .pptx to that folder.
```

The task then shows as active for every Monday at 9:00am. His customized skill builds the three pages from whichever variance workbook is newest and writes the .pptx to the board-prep folder.